**Two different PHP errors from what looks like the same call**

*Some of my `MessageParam::with($content, $role)` calls die with `UnhandledMatchError` and others with `TypeError`. Two bugs?*

It's one bug: the arguments are in the old order. The Claude PHP SDK for API version `2026-10-21` takes `role` first, and the error you see depends on the values. Two strings, as in `MessageParam::with('Hello, Claude', 'user')`, produce `UnhandledMatchError`. If `content` is a list, or `role` is an enum case, PHP throws a `TypeError`. PHPStan does not warn about the `UnhandledMatchError` case, so search for positional calls yourself. Swap the arguments, or call the role's class:

```php
UserMessageParam::with('Hello, Claude');
```